**An afternoon of floor plans in a suspect sandbox**

An architecture studio's agent spent hours generating floor-plan variants. The session has ended, but the operator suspects that a downloaded plugin is still running code in the sandbox. The plans haven't been saved anywhere else.

Self-hosted Claude Managed Agents puts a trade-off in front of her. Stopping the sandbox of a session that has ended can delete its files, so the decision about copying the session's files must come before the stop. Copying has a cost, though: the sandbox's code keeps running for as long as the copy takes. She has to weigh the plans against more running time for the plugin.

A second loss comes with the manual procedure. Stopping a sandbox by hand drops any memory edits that the worker hasn't uploaded.